Dots, spaces and similar characters in an MCP server's configured name become underscores in the names of that server's tools, and Claude Code permission rules follow the tool-name spelling. Suppose you configured a server as `my.server` and want one rule covering all of its tools. Replace the dot with `_` before writing the rule, and the correct result is `mcp__my_server__*`.